Marisol maintains the booking software for a chain of language schools. This morning the job that creates video lessons began failing, and she wants to rule out the usual mistakes before she spends the afternoon reading logs.

The partner-built Zoom plugin in Anthropic's knowledge-work-plugins GitHub repository has a document for this moment: the "REST API 5-Minute Preflight Runbook", at `skills/rest-api/RUNBOOK.md`. It is meant to be used before deep debugging, and it catches common Zoom REST API integration failures fast.

Marisol also wonders whether every skill needs such a file. The runbook answers that itself. `SKILL.md` is the standard entrypoint for an agent skill, while the runbook is an operational convention that is recommended but is not a required skill file.